A sales and compliance coordinator at a contract manufacturer has contributed old quotes, problem reports, a certificate and supplier terms. She would like to know where each piece of paperwork ends up.

In the Claude for Manufacturing plugin, the `onboarding` skill routes each classified file to the numbered step that uses it. A quote or estimate goes to Steps 9 and 10, which take the quote layout, plus labor, burden and margin if the document states them. An NCR (nonconformance report), 8D corrective action report, trade memo or RFQ (request for quotation) package goes to Step 9 for its template structure.

Her quality manual or certificate goes to Steps 8 and 7, for standards and revisions, certificate expiry and processes. Clause lists and T&Cs go to Step 8 for supplier clauses and commercial terms, as does an approved supplier list, read for approved suppliers by commodity.